**A `confirm` callback that delegates every decision to `askUser`**

`confirm` is the approval option of the beta computer toolset class, `BetaAbstractComputerToolset20260801`, in Anthropic's TypeScript SDK. Written as below, it routes each call the driver runs to `askUser`, a function you write that asks a person, and `ctx.member` supplies the tool's name for the prompt. Before pointing the driver at anything other than a throwaway machine, read and follow the computer toolset's five safety steps, the first of which is isolating the desktop in a dedicated container or VM per session.

```typescript
confirm: (ctx) => askUser(`Allow the "${ctx.member}" tool?`)
```